**Annotated code: a single-resend wrapper in Python**

On Claude Opus 5.6 and Claude Sonnet 5.6, output that never matches a JSON output schema comes back from the Claude API as a billed HTTP 200, and a batch records it as `succeeded`. Since the SDKs raise no API error and make no retry, the application supplies its own. In this wrapper, `request` holds the usual arguments, including `output_config` with its `format`.

```python
import json

def get_json(client, request):
    for attempt in range(2):
        response = client.messages.create(**request)
        if response.stop_reason == "schema_enforcement_failed":
            continue  # discard the response
        if response.stop_reason != "end_turn":
            raise RuntimeError(response.stop_reason)
        texts = [b for b in response.content if b.type == "text"]
        return json.loads(texts[-1].text)
    raise RuntimeError("schema_enforcement_failed twice")
```

**The `continue` line** keeps nothing. A failed response can have empty `content` or truncated JSON, and its tool calls must not run. The resend can succeed, but server tools can run again, and on a message thread it must be sent as a new thread.

**`texts[-1]`** selects the last `text` block, where the JSON is read at `end_turn`. Callers should look values up by key, as their order can vary. `messages.parse()` in Python and TypeScript reads the first `text` block, so `messages.create()` is the method to use with server tools. A version built on `parse()` would need to catch an error for cut-short JSON and test for a null `parsed_output` when `content` is empty.

**The final `raise`** stops the loop. Check that prompt and schema request the same keys and values. If the input is missing a required value or is a case the schema can't express, log it or pass it to a person.